Starting from a trial balance, a user can describe the desired result in ordinary words: "Build a three-statement model from this trial balance." Someone who already holds an empty template can instead write, "Populate this LBO template with a $500M purchase price and 6x leverage." Both jobs, creating a new model from a plain-language description and filling in an existing template, are handled by Claude for Excel, the add-in that brings Claude into Excel for Pro, Max, Team, and Enterprise plans. A person should review the output before it goes to a client as a final deliverable.